# A linked customer as a state machine

Modeling Linked billing (a Claude Platform OAuth beta) as states helps a back end decide its next move after a customer approves the app.

**State 1: code received.** The callback passed its checks and holds an authorization code, valid for 5 minutes. Leave this state at once by posting JSON to `https://auth.claude.com/v1/oauth/token` with `grant_type` set to `"authorization_code"`, plus `code`, `code_verifier`, `client_id`, `client_assertion`, the `redirect_uri` used in the pushed authorization request, and `client_assertion_type` set to `"urn:ietf:params:oauth:client-assertion-type:jwt-bearer"`.

Transitions:

- Success leads to state 2.
- A timeout loops back once: resend the identical code.
- `invalid_grant` means that the redirect URI or PKCE verifier was wrong, or that the code had expired or been used already. A wrong URI or verifier spends the code, and the customer has to approve again.

**State 2: response in hand.** Persist what came back:

| Field | Purpose | Storage |
| --- | --- | --- |
| `connection_id` | Lets your back end end the connection later | Customer's record |
| `access_token` | The customer's token, not your service account's; bills this customer alone for up to 1 hour | Secret |
| `refresh_token` | Gets new access tokens; present when `offline_access` was requested | Secret |

No field identifies which Claude organization the customer chose.

**State 3: settling.** A fresh connection can need about 10 seconds after the exchange before it works. A first billed request refused with `user_profile_billing_not_authorized` during that period should be sent again after the 10 seconds end.

**State 4: settled.** The waiting period is over. If `user_profile_billing_not_authorized` still comes back, the delay no longer explains it, and the refusal needs troubleshooting.